**The `all` value and Compute Engine reads**

`all` is the value of `SELF_HOSTED_AGENT_PROXY_BLOCK_DANGEROUS_CLOUD_CALLS` that turns on every block type for calls made as the cloud identity of Claude Code's self-hosted Agent Proxy:

```
SELF_HOSTED_AGENT_PROXY_BLOCK_DANGEROUS_CLOUD_CALLS=all
```

It doesn't stop everything. Most Google Cloud Compute Engine `GET` reads stay unblocked with this setting. The blocks are best effort, so apply the Google Cloud role limits to the proxy's identity before you list Compute Engine in an entry's `allowed_hosts`, the hosts that sessions can call through that entry.